**Q: So the supplier escape chain in Claude for Manufacturing is finished once the RFQ is released, and picking the winner stays with the buyer. Correct?**

Correct on both counts. The supplier-escape-to-alternate-source chain in Anthropic's Claude for Manufacturing plugin ends at release of the request for quote (RFQ) package. The sourcing event continues, though, and the `supplier-quote-request` skill carries it on. It provides one email draft per supplier for the buyer to send, tracks responses and handles chases, reads the returned bids into one shape and compares them, and makes a recommendation. The buyer decides, and the skill records who decided and when. None of this later work is a third gate; the chain has only its two approval gates.